When developers connect local MCP servers to Claude Code, those servers are among the programs that an organization's Bash sandboxing policy leaves unconfined. The policy's limits on files, hosts, and credentials do not apply to them, even when sandboxing of Claude's shell commands is required through managed settings. An administrator who wants control over local MCP servers needs a mechanism outside the sandbox settings, and that mechanism is managed MCP.